`/tui fullscreen` relaunches Claude Code into fullscreen rendering (a research preview) and carries this state into the new session:

* The conversation as it appears on screen
* Your permission mode and effort level
* The model you last picked with `/model`
* Rules passed with `--allowed-tools` or `--disallowed-tools`
* The `--agent`, `--agents`, `--append-system-prompt`, and `--system-prompt-snapshot` flags
* A `--chrome` or `--no-chrome` launch flag, so Chrome integration stays on or off as you chose for the session